A deputy general counsel wants a finished case to stop appearing in his status overview, but he fears removing it will erase its history.

The matter-close skill in the litigation-legal plugin of Anthropic's claude-for-legal repository edits the matter's row in `_log.yaml`, the matter log, instead of removing it:

```yaml
status: closed
closed: [YYYY-MM-DD]
outcome: [resolution-type]
final_cost: [dollar amount]
last_updated: [today]   # close is the last touch; record it
```

All existing fields are retained and the row is not deleted. The matter's folder under `matters/[slug]/`, named by its short identifier, also stays. What changes for him is the overview: `/portfolio-status` filters closed matters out of active rollups.